**Turning off `enforceConsoleSignInOrgList`**

`enforceConsoleSignInOrgList` set to `false`, or removed from the managed profile, lifts the limit on Claude Console organizations in Claude Desktop 5.11492.0 or later. For Claude Console sign-in, the app applies a change to this key, or to the allowed IDs in `forceLoginOrgUUID`, shortly after its next configuration re-check. Neither an update nor a restart is needed. Two cautions apply: changing `forceLoginOrgUUID` still starts the `relaunchEnforcementHours` countdown, and removing the entire profile lifts nothing until the app restarts.